**Q: We usually reach S3 through access point aliases, but I gather the skills mount on a Bedrock agent wants the real bucket name. Is that so in the Anthropic Terraform provider?**

That is so. In the `anthropic_beta_bedrock_agent` resource, a Managed Agents agent on Amazon Bedrock, the `skills.s3_mount.s3_uri` field takes the bucket's name, not an access point alias. The bucket must also be a general purpose bucket.

The value identifies the S3 folder to mount and is written `s3://bucket/folder/`, with one or more folder names after the bucket. It can be up to 1024 characters, counted with any `{session_id}` filled in. `{session_id}` is a template variable that can stand as a folder name, and the service replaces it with each session's own ID when that session is created.